A developer building a news briefing product is writing design notes and wants to answer one question: if Claude produces malformed arguments for a tool that runs on the server side, does that tool execute anyway?

Strict tool use on the Claude API settles most of this. Setting `strict: true` on a tool makes Claude's inputs follow its JSON Schema, though an individual call might still fail to match. A strict server tool runs only on a call that matches its schema, so a mismatched call doesn't trigger it.

Code execution is the exception. The rule that a strict server tool waits for a matching call doesn't cover it. The briefing product's notes should record both halves: strict server tools run on matching calls only, and any logic around code execution shouldn't rely on that rule.